**Why Claude Code asks before each edit to your mod**

You may be working in `acceptEdits` mode and still see an approval prompt every time Claude changes your mod, the event-handling plugin you are developing in Claude Code (v2.1.287 or later). The same prompts appear in `default` mode. They are expected: the mod's folder was loaded for the session with the `--plugin-dir` flag, and Claude Code treats any directory loaded that way as a protected path, so each of Claude's edits there waits for your approval.